Fatima has moved from nursing into health education, and the short description on her Claude page still names her old job. She wants to rewrite it and add her new website.

Both changes are edits to her Claude profile, a feature in beta on Ultra plans and unavailable in Claude Mobile. She opens her profile, clicks "Edit" or the pencil icon, makes her changes, and clicks "Save." She may need to click the three dots first, then "Edit profile."

What she can change depends on her plan. Adding or changing the name, bio, links, or collections requires a paid plan. Someone whose only paid plan is Team or Enterprise may only be able to edit the bio and photo, so in that case Fatima might be able to update her description but not her website link. The username can't be changed once chosen.